`edit` performs string replacement in a file, and it is one of eight built-in tools in Claude Managed Agents (beta). Next to it, `read` reads a file from the sandbox filesystem and `write` writes a file there. `glob` does fast file pattern matching with glob patterns, while `grep` searches text with regex patterns. `bash` runs bash commands in a shell session. For the web, `web_fetch` retrieves content from a URL and `web_search` searches for information; neither of these two is available on Amazon Bedrock.